Infor M3 is the only Infor product with a supported connector in the Claude for Manufacturing plugin. It is a different product from Infor CloudSuite Industrial and from Infor LN, and the plugin treats those two as named systems without a supported connector. If a user answers only "Infor" during setup, the `onboarding` skill has Claude ask which one they mean.